**Single sign-on for a Claude Desktop on 3P gateway**

Single sign-on is one of the ways Claude Desktop on third-party (3P) authenticates to a self-hosted LLM gateway. Each user signs in at the organization's identity provider with their own work account, which gives per-user attribution and brings the provider's enforcement, such as multi-factor authentication (MFA) and conditional access. The administrator configures the gateway to check the signature, audience, and issuer of the token that the app sends. Single sign-on has its own setup procedure, which replaces the standard **Configure the app** step.